**Q: The seller keeps adding folders, and every summary I email out is outdated almost immediately. Is there a better way to keep the deal team on one version?**

Have Claude Cowork publish the document index and material-issues list as an artifact, which gives the deal team a single link. A diligence summary goes stale as soon as the seller uploads more documents, so ask for a re-run and a change note as well:

```
Publish the document index and material-issues list as an artifact for the deal team. Re-run it against the connected data room and keep a short "what's new since the last run" note at the top.
```

The note at the top shows readers what changed since the previous run.